**Reading current Claude Platform documentation from an agent session**

An assistant that writes code against the Claude API has two ways to read the live documentation, and they come in a fixed order of preference.

The first is the Claude Platform docs MCP server, which is the recommended route. It exposes four tools. The main two are `search_docs` and `get_doc`, and the other two are `get_navigation` and `get_api_endpoint`. When `search_docs` and `get_doc` from this server are present in the session, they are the ones to call.

A tool's short name does not establish where it comes from, since another MCP server can also publish something called `search_docs`. The test is the name of the server: a tool counts as part of the Claude Platform docs server only when that server's name contains `claude-platform`. In Claude Code the server is visible in the tool's full name, which begins with `mcp__` and continues with the server name. An example is `mcp__claude-platform-docs__search_docs`.

The second route is a plain HTTP fetch. It applies in two situations: the docs server's tools are missing from the session, or a call to one of them has failed. A web fetch tool works, and so does `curl`. Docs URLs on platform.claude.com that end in `.md` return Markdown, so this command retrieves the Claude API pricing page in that format:

```bash
curl https://platform.claude.com/docs/en/about-claude/pricing.md
```

The fetch should be attempted instead of being written off in advance as blocked.